Replacing the card on file for a Claude Console organization is a job for someone who holds an Admin or Billing role. On the Billing page (platform.claude.com/spending/billing), a pencil icon appears beside the current payment method. Clicking it leads to a form for the new card details, and the "Update" button submits them. That form is the "Update payment method" modal.